**Q: I've seen two different Claude Code messages about running out of usage credits. Do I need to top up right away for both?**

Not for both. When Claude Code shows `Usage credits ran out before the response was finished.`, the fix is to add usage credits.

The second message, `Out of usage credits · waiting for auto-reload`, comes with a condition. Claude Code is waiting for the auto-reload, so let the wait finish first. Add usage credits if the request still fails after that wait. Checking which of the two texts is on your screen tells you whether to act immediately or to see how the request turns out.